`repo:<owner>/<repo>:` opens the `sub` (subject) claim of a GitHub Actions identity token, and the trigger supplies the remainder. A branch push adds `ref:refs/heads/<branch>`. A pull-request run adds `pull_request`. An environment-gated deployment adds `environment:<name>`. Pushing to main in `your-org/your-repo` therefore yields `repo:your-org/your-repo:ref:refs/heads/main`. In Workload Identity Federation for the Claude API, Anthropic federation rules match against this claim to determine which runs can authenticate.